**Model support in the Anthropic Java SDK, February to June 2026**

The Anthropic Java SDK is the Java client library for the Claude API. Its releases record two kinds of model change: additions, which brought support for a new model, and deprecations, which marked an older model as deprecated.

Several additions fell between February and June 2026. Version 2.15.0, released on 2026-02-19, added claude-sonnet-4-6. The same release carried top-level cache control (automatic caching) and a connection pooling option for the client. On 2026-04-07, version 2.21.0 added claude-mythos-preview together with the US multi-region endpoint for Vertex, and the Vertex EU region followed two days later in 2.24.0 (2026-04-09). Version 2.26.0 of 2026-04-16 brought claude-opus-4-7, alongside token budgets and user_profiles. At the end of June, version 2.46.0 (2026-06-30) added support for claude-sonnet-5.

Deprecations in the same period came in three steps:

| Version | Date | Marked as deprecated |
|---|---|---|
| 2.15.0 | 2026-02-19 | haiku-3 |
| 2.25.0 | 2026-04-14 | Sonnet and Opus 4 |
| 2.37.0 | 2026-06-05 | Claude Opus 4.1 |

Reading both lists together shows what a given SDK version covers. A project on 2.20.0 (2026-04-01) already has claude-sonnet-4-6 and the haiku-3 deprecation, but it predates SDK support for claude-mythos-preview and claude-opus-4-7. A project on 2.30.0 (2026-05-06) includes claude-opus-4-7 and the Sonnet and Opus 4 deprecation, yet it came before the Claude Opus 4.1 deprecation and before claude-sonnet-5. The Opus deprecations were separate events: Opus 4 was marked in April 2026 and Opus 4.1 in June 2026.